`decode-token` is a `self-hosted-runner` subcommand that reads claims from the session JWT. In Claude Code self-hosted environments (public beta on Team and Enterprise plans), a wrapper script, which the runner starts in place of the Claude Code binary, calls it like this:

```bash
"$CLAUDE_RUNNER_CLAUDE_BIN" self-hosted-runner decode-token
```

That pattern doesn't work in the `checkout` lifecycle hook, the script that replaces the built-in clone, because `CLAUDE_RUNNER_CLAUDE_BIN` isn't set there. A `checkout` hook that needs the session's identity verifies `CLAUDE_CODE_SESSION_ACCESS_TOKEN` with a standard JWT library, which behind a self-hosted Agent Proxy needs a runner that registers directly.